The worker's log is the place to find memory store mount failures and sync failures in self-hosted Claude Managed Agents (beta). Neither produces an error on the session: a mount failure fails the work item and leaves the session idle with no error event, and a sync failure isn't reported to the session. A refused write to a read-only store takes a different route and reaches the agent as a tool error.